**I logged out of the `ant` CLI and back in, expecting to choose another workspace. It landed me in the old one again. Why didn't logging out reset that?**

`ant auth logout` removes the active profile's stored credentials and leaves the profile's organization and workspace in place. A profile, the named slot that a sign-in is stored under, keeps those two settings for all of its later sign-ins.

You have two ways to reach a different organization or workspace. One is a new profile, which the sign-in creates if it doesn't exist yet:

```bash
ant auth login --profile work
```

As that profile's first sign-in, it lets you select a workspace in the browser, and it makes `work` your active profile. The other way is to change the existing profile's organization or workspace and sign in again.